**The main repository clones, but the private submodule doesn't**

Tomasz starts a Claude Code cloud session on his company's self-hosted runner (public beta, Team and Enterprise plans). His game's repository checks out, yet the private shader submodule, also on github.com, can't be fetched.

His runner uses the Anthropic git proxy, where Anthropic serves git for sessions. Anthropic supplies credentials only for repositories that are part of the session, and sharing a git host doesn't count. A private submodule, a dependency that a package manager fetches with git, or a plugin marketplace in another repository gets no credential from Anthropic.

Tomasz should add every repository the session needs, the submodule's included, when he creates it. His nightly cloud scheduled task needs the same care: each run is a session with the task's repositories, so as owner he adds every repository its runs need.